Sensitivity labels from Microsoft Purview (file classifications such as Confidential) can appear in three places in Anthropic's Compliance API, in beta for Claude Enterprise organizations:

- The Get file metadata response, for files in chats.
- The `files` entries in the Get chat messages response.
- The Activity Feed, on `claude_file_uploaded`, `claude_project_file_uploaded`, and `claude_project_document_uploaded` activities.

Each place can carry a `purview_sensitivity_labels` field, which reports the labels that the file had when it was uploaded.